**Preflight checklist when the Claude Security plugin isn't behaving**

The Claude Security plugin adds vulnerability scanning to Claude Code. Work through these checks on the local setup in order.

- [ ] **The plugin is installed.** In a terminal, the installation consists of running `claude`, entering `/plugin install claude-security@claude-plugins-official`, and choosing a scope in the panel. **Install for you (user scope)** covers all your projects. The plugin is ready once `Plugin is now active.` appears. The VS Code extension and the desktop app can install it too.

- [ ] **The version is recent enough.** A command or option that doesn't work is a reason to confirm that you have version 0.13.1 or later of the plugin. Claude Code updates the plugin automatically, but not if auto-update has been turned off.

- [ ] **Python answers to the right name.** Run `python3 --version`. The result must be 3.9 or later, and the interpreter must be reachable on your `PATH` as `python3`. The plugin's tooling uses only the standard library.

- [ ] **The operating system is supported.** The plugin runs on Linux, macOS, and Windows.

- [ ] **The job matches your version control.** Two jobs depend on Git: change scans, which examine only a set of changes, and turning findings into patches. Neither supports another version control system. A full scan has no such limit and works in any directory, whether or not it is under version control.

A project kept in a different version control system, or in none, can therefore get a full scan and its report, but no change scan and no patches.